Rolling back a bad prompt change, or comparing two configurations side by side, is possible in the Claude Managed Agents beta only when one agent accumulates versions over time. Creating a fresh agent on every run loses that history and leaves orphaned agents behind. The intended order is to create the agent first with `POST /v1/agents`, start sessions against it with `POST /v1/sessions`, and make changes with `POST /v1/agents/{id}`. The exception is an agent synced by `ant apply`, which is changed by editing its file.